**Q: Everyone remembers February 24, 2025 for Claude Sonnet 3.7. Did that Claude Platform release bring anything for Haiku users or for people doing tool calling?**

It brought something for each group. Claude Haiku 3.5 gained vision support that day, which enabled the model to analyze images. Advice written before February 24, 2025 about Claude Haiku 3.5 and images predates that addition.

For tool calling, Anthropic released a token-efficient tool use implementation, described as improving overall performance when using tools with Claude. These were two separate items in the release: vision support was specific to Claude Haiku 3.5, while token-efficient tool use concerned how Claude works with tools.